The message `API key is invalid.` accompanies a 401 `authentication_error` from the Claude Compliance API when the value the client sent matches no usable key. Truncation or alteration at the time the key was stored is a typical cause. Start by placing the value the client actually sends next to the secret saved when the key was created. If the saved copy turns out to be wrong too, it cannot be viewed again, because the full secret is displayed a single time. Create a new key in that case.